"I read forty messages about the launch and still couldn't say whether it slipped," a regional sales lead complains. Updates on one subject are scattered among several threads, mixed with chatter, and he has to assemble the sequence in his head.

A company digest from Claude does that assembly for him. After he enables the Slack connector and the Google Drive and Gmail integrations in Settings > Connectors, he tells Claude which week to cover and which topics he cares about. Claude reads across the connected channels, filters for the important discussions, and organizes the updates into sections by topic. He receives a clear summary of events grouped by subject, with no need to piece it together from separate messages.